A university instructor preparing a lab has two small requests for the computer-use-best-practices demo in anthropics/claude-quickstarts. He wants students to see how many tokens each turn consumes, and he wants to try a beta model that is missing from the built-in list.

The first needs no change. `print_usage` defaults to `true` and prints a `[usage]` line on every turn with token counts and cache efficiency, in the form `[usage] in=… cache_read=… out=… | cache_eff=…% | 12.3s`.

For the second he uses `extra_models`, whose default is the empty tuple `()`. It lists additional model IDs that the `--model` flag will accept, such as older or beta models that are not in the built-in enum. In a TOML file referenced by `CU_CONFIG`, it looks like this:

```toml
extra_models = ["some-beta-model"]
```